**Q: We turned off "Email updates from Anthropic", but our Owner still gets product news and everyone gets account notices. Did the setting fail?**

No, both are outside its reach. The Compliance API reports this admin setting as `email_updates_from_anthropic_enabled` in `GET /v1/compliance/organizations/{organization_id}/settings`. It says whether the organization allows Anthropic to email its members about new features, tips and offers.

Owners and Primary Owners are not covered by it, and neither is other email, such as account notices and event invitations. The value also doesn't reflect a member's own choice to unsubscribe, so a true value doesn't show which members actually receive these updates.